**I'm new to this provider. What kinds of authentication can a vault credential hold? I assumed it was bearer tokens only.**

Bearer tokens are one of three choices. On the `anthropic_beta_vault_credential` resource of the Anthropic Terraform provider, the required `auth` attribute has three optional nested configurations: `environment_variable`, `mcp_oauth` and `static_bearer`. The `environment_variable` form holds a secret that is substituted into an agent's outbound requests. The `mcp_oauth` form holds an OAuth access token to send to an MCP server. The `static_bearer` form is the one shown in the resource's documented example, with a token and an MCP server URL.